A user who asked for trend charts, column filters, frozen headers and styled typography may see none of them right after the spreadsheet is generated. The fix is to download the file and open it, because that is where the formatting and features become visible. What appears inside the conversation is Claude's chat preview, which is limited to the underlying data structure and is meant only to indicate what the spreadsheet contains.